A revenue operations analyst learns that a long-requested feature is about to ship. Account reps asked for it on customers' behalf over many months, and she has to find each one to pass on the news.

Steph Soderborg, on Anthropic's product strategy and operations team, used Claude Tag for this job, according to Anthropic's article dated August 28, 2026. Claude Tag lets a person message or tag @Claude in Slack. She asked it to consolidate the requests for an upcoming feature so that she could directly notify every rep who had asked for a customer. The list came back in about 26 minutes and covered roughly 24 accounts. Each requester got one line showing their Slack handle, team, account, and a link to the original ask.